**`projectName` and `environment`**

`projectName` and `environment` are the two naming variables among the CDK context variables, the deploy-time settings of the infrastructure stack in Anthropic's archived riv2025-long-horizon-coding-agent-demo repository. `projectName` has the default `claude-code` and serves as the prefix for AWS resource names. `environment` has the default `reinvent` and serves as the suffix for both the stack name and the secret paths. With both defaults in place, the stack is called `claude-code-reinvent`.